Use cases for Agent Skills on the Claude API cover both organizational and personal work. A Skill is an organized folder of instructions, scripts and resources that runs through the code execution tool. Organizations apply brand formatting to documents with Skills, structure notes and reports around company templates, and run company-specific analytical procedures. Individuals turn to them for custom document templates, specialized data pipelines, and conventions for code generation or deployment.